It is tempting to open the proxy's route table as soon as a tunneled call fails, but routing comes last. Start by confirming that the outbound connection to the tunnel edge is up. Then look at the inner TLS between Anthropic and your proxy. Only after those two should you examine routing and IP validation toward the upstream MCP server. That sequence covers all three layers at which a request through a Claude Platform MCP tunnel (research preview) can fail.